**Q: We run a Zoom setup with sub accounts and need to handle their SIP trunks and numbers through the API. What does the relevant scope actually include?**

That is `sip_trunk:master`, a Zoom classic OAuth scope described as "View and manage sub account's SIP trunk information" in the classic scopes reference of the Zoom plugin (anthropics/knowledge-work-plugins). Its associated APIs fall into five groups:

- **Trunks:** list, assign and delete SIP trunks.
- **Configuration:** get and assign SIP trunk configuration.
- **Numbers:** assign numbers, list SIP trunk numbers and delete all numbers.
- **Internal numbers:** add, list, update and delete them.
- **Internal call-out countries:** add, list and delete them.